A podcast show-notes tool talks to Claude Opus 5.5 directly on the Claude API. Its developer has confirmed that a tampered test conversation lost its reasoning, and now wonders whether the API says what kind of tampering it saw.

It does, through a diagnosis header. The `drop_block_probe.py` self-test exercises preserved thinking, under which a `thinking` block's `signature` records the conversation before it. After minting a block, the probe replays it with the first user message edited. On the Claude API, the diagnosis header on that response is expected to name:

```text
pattern=first_message_rewritten
```

The header accompanies one `thinking_dropped` entry in `input_transformations` with `reason: "prefix_binding_mismatch"`. The entry says that a block was dropped, and the pattern names the shape of the edit. The probe always sends the `thinking-binding-controls-2026-08-01` beta value, so the bare self-test command is enough on the Claude API.